Dmitri volunteers as maintainer of an open-source mapping library hosted on GitLab. Each bug report sends him through the same loop: read the ticket in the browser, edit code, run tests in the terminal, then return to the browser to submit the change. He would like to stop switching between tools.

Claude Code, Anthropic's coding product, is offered for turning issues into pull requests. An issue is the ticket that describes a bug or request, and a pull request (PR) is a proposed code change submitted for review. Claude Code works with GitHub, GitLab and the user's command line tools, and it covers four steps: it reads issues, writes code, runs tests and opens pull requests. Those are the steps in Dmitri's loop, and GitLab is one of the two hosting services Anthropic names.